**My script only gets 20 Slack targets back for a Claude Tag Bundle. I figured I could set the page size to 500 and grab everything in one go. Will that work?**

No, 500 is over the cap. The beta List Bundle Targets endpoint of the Claude API, `GET /v1/organizations/claude_tag/bundles/{bundle_id}/targets`, takes an optional `limit` query parameter that controls how many items come back per page. Its range is 1 to 100, and it defaults to 20, which explains the count you're seeing. The largest page you can request looks like this:

```
GET /v1/organizations/claude_tag/bundles/{bundle_id}/targets?limit=100
```

If the Bundle has more than 100 targets, fetch the rest by sending the response's `next_page` cursor as the `page` parameter.